Until now, a developer at an online ticketing service has kicked off her research agent by typing "go do this week's scan" into it. Once the job runs on a timer, no person will be present to type anything, and she wonders where the first request comes from.

The deployment file of the Field monitor quickstart for Claude Managed Agents supplies it through `initial_events`, the events that start each run. The list holds one event of `type: user.message`, and its `content` is a single `type: text` block:

```yaml
initial_events:
  - type: user.message
    content:
      - type: text
        text: |-
          Run your scan for the past 7 days and write this week's digest.
```

That sentence plays the part of her typed request, and the 7 days it names match the agent's default lookback window.